**Order of calls: from participant list to first video frame in the Zoom Windows Meeting SDK**

The raw video capture guide for Windows in the Zoom plugin, a partner-built Claude plugin in anthropics/knowledge-work-plugins, runs these stages after the app has joined the meeting and started raw recording or raw streaming.

**First, obtain a user ID.** `meetingService->GetMeetingParticipantsController()` yields an `IMeetingParticipantsController*`. Calling `GetParticipantsList()` on it returns an `IList<unsigned int>*` of IDs, accessed with `GetCount()` and `GetItem(index)`. A null controller, a null list or an empty list ends the example.

**Second, define the receiver.** A class derived from `IZoomSDKRendererDelegate`, here `ZoomSDKRendererDelegate`, overrides `onRawDataFrameReceived(YUVRawDataI420* data)` for new frames, `onRawDataStatusChanged(RawDataStatus status)` for raw data status changes, and `onRendererBeDestroyed()`, which is called before the renderer is destroyed.

**Third, create the renderer.** The guide says to call the global function `createRenderer()`, not `CreateRenderer()` and not `new`. The call fills an `IZoomSDKVideoSource*`, and the delegate is deleted if creation fails.

**Fourth, set the resolution.** This must happen before subscribing. The choices are 90P, 180P, 360P, 720P and 1080P, and higher ones trade more CPU and bandwidth for better quality.

**Fifth, subscribe.** Once `subscribe` returns `SDKERR_SUCCESS`, frames arrive asynchronously in `onRawDataFrameReceived()`.

```cpp
IZoomSDKVideoSource* videoHelper = nullptr;
ZoomSDKRendererDelegate* videoDelegate = new ZoomSDKRendererDelegate();

SDKError err = createRenderer(&videoHelper, videoDelegate);
if (err != SDKERR_SUCCESS || !videoHelper) {
    delete videoDelegate;
    return;
}

videoHelper->setRawDataResolution(ZoomSDKResolution_720P);

err = videoHelper->subscribe(userId, RAW_DATA_TYPE_VIDEO);
if (err != SDKERR_SUCCESS) return;
```